**Places a Claude Tag channel job doesn't post**

A Claude Tag channel job is a routine, or standing job, that belongs to a Slack channel. Claude doesn't post its output into a different channel that is private or externally shared, nor into a DM or group DM, and it doesn't message people directly. One exception exists: Claude sends a completion or failure notice to whoever set up the routine, provided that person's Slack account is connected to their Claude account.